**Skill trigger testing**

Trigger testing checks that a Claude Code skill actually loads when it should. A skill is a folder with a `SKILL.md` whose frontmatter says when it triggers. The test is to ask Claude to do the relevant task in different ways and confirm that the skill loads each time. For an API security skill, that could mean one request to create an endpoint and another to review API code.